Developers at a manufacturer's head office cannot reach the company's Claude Gateway from their desks, and the ticket lands with Marek, a network administrator. The gateway runs on Cloud Run with internal-only ingress, deployed by the Terraform module in the anthropics/claude-code repository, and it is addressed by its `run.app` URL.

Internal ingress alone does not carry corporate on-prem traffic to `run.app`. Three pieces of networking have to exist:

1. A Private Service Connect endpoint for Google APIs, which is an internal VIP (virtual IP address) in the VPC.
2. A Cloud DNS private zone for `run.app` that resolves `*.run.app` to that endpoint's IP.
3. Routing from the on-prem network to the endpoint over Cloud VPN or Interconnect.

Marek checks each in turn. Google's page "Private networking and Cloud Run" at https://cloud.google.com/run/docs/securing/private-networking is the reference that the module's README points to.